**Left-out response: first running result, then another running result**

A first running result, the `status: "running"` block that makes a call async on the Claude Messages API, is not a place for output. So when Claude's response was left out of `messages`, the last `user` message holds that block, and the call's new result is also running, leave the block as it is. Keep waiting and include the new output in the call's final result. To deliver it sooner, send the request again, then send the output as a late result (a later `tool_result` block for the same call) after Claude's response.